**Keeping the CA key and connect token away from the tunnel proxy**

The certificate authority's key and the connect token must stay unreadable to the proxy of a Claude Enterprise MCP tunnel. The reference Docker Compose file achieves this by mounting single files instead of the whole `data` directory: `./config/mcp-proxy.yaml`, `./data/tls.crt` and `./data/tls.key`, each with `read_only: true` and `create_host_path: false`. The container receiving them runs with `-config=/etc/mcp-gateway/config.yaml` and `-tunnel-domain=${TUNNEL_DOMAIN:?}`, and its service name is `mcp-proxy`.